# `OTEL_LOG_TOOL_DETAILS` in Claude Code

`OTEL_LOG_TOOL_DETAILS` is an environment variable that restores real plugin names on some Claude Code OpenTelemetry events. Set it to `1` on the machines that export telemetry; one place to do so is the `env` block of the managed settings that already configure the exporter. With it set, `plugin_loaded`, `plugin_installed`, and `skill_activated` carry real names in place of the redacted or omitted values.

```text
OTEL_LOG_TOOL_DETAILS=1
```